**Q: Tight deadline. Which binder-gauntlet check do I run first?**

Start with the controls, check A3. The order of work that the binder-gauntlet skill (anthropics/life-sciences repository) gives for when time is short puts them ahead of everything else, and it also runs them through each new protocol as that protocol is introduced. Adding a new prediction protocol midway therefore means running the controls through it too. In A3, the positives are a natural partner or known binder of the target, taken from a deposited complex if one exists. The negatives include composition-preserving scrambles of several designs, a well-folded unrelated protein of similar size, and a decoy target. A design that scores with the negatives fails the check.